**Q: Claude Code was asking me to approve some settings from my company, then an error closed the prompt before I picked anything. Did that count as accepting?**

It didn't. If an error closes the security approval dialog before you answer, Claude Code doesn't apply the delivered server-managed settings that needed your approval, and it stays on the settings you last approved. You will see the dialog again in the next session that can display it. An interactive session that can't show the dialog at all is handled the same way: the delivered settings aren't applied, the last-approved ones remain in effect, and the question waits for a session able to present it.